A change request at a solar-panel installer asks the developer to list every setting her change will touch. She is putting the company's own AWS KMS key on the workspace behind its quoting assistant, and her draft lists only the encryption key.

The draft is one item short. On Claude Platform on AWS, attaching a customer-managed encryption key (CMEK) also turns on Access Transparency for that workspace, unless it is already on. Access Transparency can't be turned off, so she should mark it as permanent, alongside the key attachment, which can't be undone either. Her prerequisites list needs related entries: the Compliance API must be on, and Anthropic must have approved the organization for Access Transparency. Without those, Anthropic can refuse to attach the key.